# How to Fetch Unidentified Addresses from TRES Finance

These are the data-fetching steps of `tres-export-3rd-party-contacts`, a skill in the TRES Finance plugin for Claude Code that exports external counterparty addresses to an XLSX workbook. All of its GraphQL calls go through the `execute` tool of the **user-tres-finance** MCP server.

**1. Check the session.** The skill tells Claude to call `get_viewer`, passing no arguments, to confirm that the session is active and to note the organization name.

**2. Run the query.**

```graphql
query UnidentifiedAddresses($limit: Int, $offset: Int, $identificationState: String, $excludeInternalAccounts: Boolean, $fiatCurrency: String) {
  accountTxsSummary(
    limit: $limit
    offset: $offset
    identificationState: $identificationState
    excludeInternalAccounts: $excludeInternalAccounts
    fiatCurrency: $fiatCurrency
  ) {
    totalCount
    results {
      accountIdentifier
      displayName
      inflowTxCount
      outflowTxCount
      inflowFiatValue
      outflowFiatValue
    }
  }
}
```

The selection asks for `totalCount` once and for six fields on each result: `accountIdentifier`, `displayName`, the two transaction counts (`inflowTxCount`, `outflowTxCount`) and the two fiat values (`inflowFiatValue`, `outflowFiatValue`).

**3. Supply the variables for the first call.**

```json
{
  "limit": 500,
  "offset": 0,
  "identificationState": "UNIDENTIFIED",
  "excludeInternalAccounts": true,
  "fiatCurrency": "usd"
}
```

With `identificationState` set to `"UNIDENTIFIED"`, `accountTxsSummary` is the same query that the TRES UI uses for its "Unidentified Addresses" tab under Accounts. The organization's own wallets are already excluded, and only external counterparties that have not been named come back.

**4. Paginate.** Repeat the call, raising `offset` by 500 each time, until every entry counted in `totalCount` has been collected.